Priya translates contracts as a freelancer and subscribes to Claude Pro. During a long afternoon of work she worries that Claude might start charging her beyond the subscription with no signal, so she keeps a kitchen timer next to her laptop and tries to guess how much of her allowance is left.

She doesn't need the timer. On Pro, Max and Ultra plans, Claude shows a notification as she nears her session limit, which resets every five hours, or one of her weekly limits. That notice arrives before her requests move to usage credits, the pay-as-you-go balance billed at standard API rates and charged separately from the subscription. Verified Ultra accounts have no five-hour limit, and Max and Ultra plans add a separate weekly limit for Fable. For live figures, Priya can open Settings > Usage.